**cosign release verification for MCP tunnel charts and images**

cosign release verification decides whether a Claude Enterprise MCP tunnel chart or image may be used: one that fails must be neither installed nor run. Two errors have fixes you can apply yourself. With `tuf refresh failed`, allow the connection to `tuf-repo-cdn.sigstore.dev`, or run the verification on another machine. With `no signatures found`, check that cosign is version 3 or later, that the address is the public one on `us-docker.pkg.dev`, and that the digest matches the MCP tunnel releases list. Verify again after those checks.